The command-development skill in Anthropic's plugin-dev toolkit has six maintenance guidelines for anyone updating it. Keep SKILL.md, the core skill file, focused on fundamentals. Move detailed specifications to references/. Add new examples/ for different use cases. Update frontmatter when new fields are added. Use imperative/infinitive form throughout. Test that the examples work with current Claude Code.